**Body idle timeout**

The body idle timeout is a Claude Code timer that aborts a request when no bytes arrive for 5 minutes by default. The wait for response headers counts toward that time. It runs on providers other than these three: the direct Anthropic API, Claude Platform on AWS, and Amazon Bedrock with `CLAUDE_ENABLE_BYTE_WATCHDOG_BEDROCK=1` set. `API_FORCE_IDLE_TIMEOUT` changes the coverage, with `0` turning the timeout off and `1` turning it on for every provider.